# Briefing for deal teams: questions about ai-tool-handoff

**What is it?**
`ai-tool-handoff` is a skill in the corporate-legal plugin of Anthropic's claude-for-legal repository. It applies when a team uses Luminance, Kira or a similar bulk-review tool to pull clauses out of a large set of contracts.

**Will it operate Luminance or Kira for us?**
No. The extraction itself is run by a person or through the tool's own interface. The skill's responsibility is the handoff before the extraction and the QA, or quality check, after it.

**Who determines how closely the tool's output is checked?**
That depends on the trust level, which can be use as-is, spot-check or full re-review. The skill does not choose among them. The level is set at cold-start, the first-run interview launched with this command:

```
/corporate-legal:cold-start-interview
```

It is based on the team's experience with the tool and is saved in the practice profile at `~/.claude/plugins/config/claude-for-legal/corporate-legal/CLAUDE.md`, where the skill reads it.

**Can the QA summary be circulated freely?**
The skill warns against treating it that way. Its QA summary derives from documents in the VDR (virtual data room) that are privileged, confidential or both, and the summary inherits their privilege and confidentiality status. Sending it outside the privilege circle can waive privilege.

**Where should the summary be kept?**
It should be stored with the matter's privileged files, as the skill instructs, because of that inherited status and the risk of waiver.